Matching PyTorch to a machine's CUDA version comes down to the last part of one URL. For CUDA 12.1 the command is `pip install torch --index-url https://download.pytorch.org/whl/cu121`; CUDA 11.8 swaps the ending for `cu118`, and a CPU-only setup uses `cpu`. The commands `nvidia-smi` and `nvcc --version` show which CUDA version is present. This mapping comes from the scvi-tools environment reference, `environment_setup.md`, in Anthropic's Bio-Research plugin.